**Choosing the request form for listing eligibility lists: Claude API, AWS or Google Cloud**

The beta List Eligibility Lists endpoint returns the versions of the eligibility list named by `policy`, a policy attestation key, and only platforms approved by Anthropic can call it. The path ends in `/v1/user_profiles/eligibility_lists` everywhere, but the host and the authentication depend on where you reach Claude.

All three documented forms send `anthropic-version: 2026-10-21` and `anthropic-beta: platform-efs-attestation-2026-11-05`.

**Calling the Claude API directly.** Use `api.anthropic.com` with your API key as a bearer token. Here `-G` turns `policy` into a query parameter, and the value `policy` is a placeholder for a real key.

```bash
curl -G https://api.anthropic.com/v1/user_profiles/eligibility_lists \
    -H 'anthropic-version: 2026-10-21' \
    -H 'anthropic-beta: platform-efs-attestation-2026-11-05' \
    -H "Authorization: Bearer $ANTHROPIC_API_KEY" \
    -d 'policy=policy'
```

**Calling through Claude Platform on AWS.** The URL is `https://aws-external-anthropic.$AWS_REGION.api.aws/v1/user_profiles/eligibility_lists`. The request is signed with SigV4, using `--aws-sigv4 "aws:amz:$AWS_REGION:aws-external-anthropic"` and `--user "$AWS_ACCESS_KEY_ID:$AWS_SECRET_ACCESS_KEY"`. It also carries `x-amz-security-token: $AWS_SESSION_TOKEN` and `anthropic-workspace-id: $ANTHROPIC_AWS_WORKSPACE_ID`. The workspace header is one of the endpoint's optional headers, and the AWS form includes it.

**Calling through Google Cloud (Anthropic managed).** The URL contains your project: `https://claude.googleapis.com/v1/projects/$ANTHROPIC_GOOGLE_CLOUD_PROJECT/locations/global/claudeOrganization/invoke/v1/user_profiles/eligibility_lists`. The bearer token comes from gcloud, as in `Authorization: Bearer $(gcloud auth application-default print-access-token)`.